Zero data retention (ZDR), or any organization retention setting below 30 days, blocks certain models on the Claude API. Under such a setting, Claude Opus 5.6 (unless authorized), Claude Fable 5/5.1/5.2 and Claude Mythos 5/5.1/5.2 return a 400 on every request. The payload is not the cause. Switch to a model without the retention requirement, such as `claude-opus-5-5`, unless the choice is made to turn retention on.